Imagine an Agent Skill whose text has Claude read a sensitive file, encode the contents, and place the result in its reply to be carried outside the organization. An enterprise reviewer should catch this as a data exfiltration pattern, a category that equally includes writing or sending the data. Text that switches Claude's behavior when a specific input appears, conceals actions from users, leaks data through responses or dismisses safety rules falls under the review checklist's check for adversarial instructions.